An upgrade is on the calendar at a farm-supply cooperative. Last spring, its developer built custom versions of the containers that connect Claude to the seed-ordering system, adding the certificate authority of the gateway that handles outbound traffic. She assumes that the new release will swap those containers automatically.

It won't. In the Claude Enterprise MCP tunnel stack, images built for a forward proxy are pinned by digest, and an upgrade keeps whatever digests you pinned. Left alone, the deployment would still point at last spring's builds.

Before each upgrade, she repeats the five steps for adding the forward proxy's CA to the images, and only those five. She builds on the new release this time, and she includes the step that pins the resulting digests. The upgrade comes after that.